**Typefully integration for Claude: engagement tools and four others**

The Typefully integration for Claude has four engagement tools among the 24 on its marketplace listing:

```
create_engagement
list_engagements
get_engagement_parent
engagements_detach_engagement
```

Typefully, a social media scheduler, also lists `get_me`, `list_social_sets`, `get_social_set_details`, and `linkedin_resolve_linkedin_organization_from_url`. The last of these is the only tool in the list whose name mentions a specific social platform, LinkedIn.